A city-parking app's developer is writing a troubleshooting note for teammates who maintain the agent that reconciles street-sign surveys. She wants to list the situations in which asking the agent for its plan leads nowhere.

The agent uses dynamic workflows on Claude Managed Agents (beta), where the workflow it writes for a run is obtained only by asking it in a paid turn. That workflow can't be obtained in cases such as these:

- the session has had no run yet;
- a run is still open;
- the session is archived;
- the agent no longer has the workflow;
- the phase names in the printout differ from the run's `workflow_run.created` event, which cuts names to 64 characters.

In each case the team says plainly that the workflow is missing and works from the run's events and threads. Running the job again is no remedy, as a new run has a new workflow.